The easy half is done for a podcast network's ad-script writer: SPIRE, the reference implementation of the SPIFFE identity standard, hands it a signed identity token whenever it asks. Its developer now wonders what Anthropic has to be told before that token counts for anything.

Workload Identity Federation (WIF) needs two registrations ahead of the first exchange.

The first is a federation issuer. Register the OIDC discovery URL of the SPIRE trust domain, the address where the SPIRE OIDC Discovery Provider publishes its discovery document and signing keys. This lets Anthropic validate the token.

The second is a federation rule that matches the workload's SPIFFE ID, the URI shaped like `spiffe://<trust-domain>/<path>`. This singles out the ad-script writer.

With both in place, the workload presents its JWT-SVID (the signed token carrying that SPIFFE ID) to Anthropic's token-exchange endpoint to reach the Claude API.